**MCP tunnels on Claude Platform: ZDR result and where the data flow is explained**

MCP tunnels on Claude Platform let Claude Managed Agents and the Messages API reach private Model Context Protocol (MCP) servers. The feature is a research preview and is not eligible for zero data retention (ZDR), so a workload that has to run under ZDR cannot treat tunnel use as covered. Details on the data-flow boundary and on subprocessors appear in the Security model part of the MCP tunnels on Claude Platform page. Cloudflare, which provides the outbound transport, acts as a subprocessor for this research preview.